**Q: The ip-legal cold-start interview puts escalation answers in their own section of the practice profile, right?**

No. In Anthropic's claude-for-legal repository, the ip-legal plugin's `cold-start-interview` skill tells Claude to record them as escalation routing inside `## Enforcement posture`, "not as a separate section." Those answers include how people escalate today (Slack, email, a ticket, or a standing meeting) and what turnaround is realistic (same day, 24 hours, or end of week). The plugin's skills that produce trademark clearance, freedom-to-operate (FTO) or open-source (OSS) findings use that routing, so `## Enforcement posture` is the place to look if you want to check or change it.